**When an MCP client keeps per-request metadata instead of falling back**

Receiving a `DiscoverResult` or an `UnsupportedProtocolVersionError` from a `server/discover` probe over stdio tells a Model Context Protocol (MCP) client to keep using per-request `_meta`. Over HTTP, the same signal is a first such request that succeeds or comes back with a modern error. These are the responses of a modern server (revision `2026-07-28` or later). The client able to read them while also supporting the legacy `initialize` handshake of `2025-11-25` and earlier is called dual-era, and the connection works in modern mode.